**Claude Tag audits, version control sync and Activity Feed events**

An audit through the Claude Tag API (beta, Claude Enterprise only) shows which settings apply in Slack channels and where they come from. Two related jobs belong to other approaches. Syncing settings from version control is the way to check channels against configuration that you keep yourself. Claude Tag Activity Feed events are the way to find out who changed a setting.